**We use OpenTelemetry. Should trace headers in MCP `_meta` be namespaced, like `io.modelcontextprotocol/traceparent`?**

No, use the bare keys. The Model Context Protocol (MCP) specification 2026-07-28 reserves `traceparent`, `tracestate` and `baggage` in `_meta` for OpenTelemetry trace context propagation, as an exception to the prefix requirement for `_meta` keys. When present, `traceparent` and `tracestate` values MUST follow the W3C Trace Context format, and `baggage` MUST follow the W3C Baggage format.

The exception keeps compatibility with existing implementations and with the OpenTelemetry semantic conventions for MCP. A request's `_meta` carrying trace context looks like this:

```json
"_meta": {
  "io.modelcontextprotocol/protocolVersion": "2026-07-28",
  "io.modelcontextprotocol/clientCapabilities": {},
  "traceparent": "00-0af7651916cd43dd8448eb211c80319c-00f067aa0ba902b7-01"
}
```